To have Claude Desktop on third-party (3P) retrieve claude.ai chats and projects without handling an export file, the user first grants access in the browser and then starts the download in the app. The browser part involves signing in when asked, choosing an organization when the account has several, and clicking **Authorize**. It begins with **Sign in to claude.ai…** in the **Import from Claude** wizard. The button that then requests the export from claude.ai, downloads it, and summarizes its contents is **Fetch export**. This route is unavailable in organizations with customer-managed encryption keys.